**SEP-1613 schema validation requirements**

SEP-1613, created on 2025-10-06 for the Model Context Protocol (MCP), places two validity requirements on embedded schemas. First, a schema MUST be valid according to its dialect, which is either the JSON Schema version declared in its `$schema` field or the default, JSON Schema 2020-12. Second, a tool's `inputSchema` field MUST NOT be `null`. The proposal is preserved as a Final historical record, so the current MCP specification should be consulted for today's rules.